An audit script that diffs a local file against a Claude organization's IP allowlist, read through the beta Admin API, can report false mismatches unless it allows for normalization. An entry sent as `2001:DB8:0:0::/48` is held as `2001:db8::/48`, the bare address `203.0.113.5` gains a `/32` suffix, and `203.0.113.5/24` turns into `203.0.113.0/24`. If a write includes two entries for one network, it is refused. The network appears in `ip_range`, you keep one entry for it, and the code is 400 `ip_allowlist_duplicate_range`.